**`--push-outcome-on-release`**

`--push-outcome-on-release` makes a Claude Code self-hosted runner attempt a best-effort push of a session's outcome branches before releasing it, so the resumed session starts from those commits. Set it on every runner in the environment, because a runner without it resumes the session from its starting branch. First restrict who can push to `claude/*` refs on the source remote: on resume, the runner fetches the previously pushed branch without verifying who pushed it. Self-hosted environments are in public beta on Team and Enterprise plans.